**Q: My async tool loop on the Claude Messages API only handles tool calls and finished turns. Isn't that every way a response can end?**

It isn't. A response's stop reason says why Claude stopped generating, and reasons such as `max_tokens` and `refusal` end an async tool loop early, so your application should handle them. For `max_tokens`, raise the `max_tokens` value in the loop's request and run it again.

An early exit matters here because slow tools may still be running in the background. Put cleanup in a Python `finally` block: add unsent final results to your `messages` list, stop the remaining work, and end each stopped call with a `tool_result` whose `status` is `failed`. If you plan to send the conversation again later, save `messages` right after that cleanup.